**Q: I use Claude Code inside VS Code and I'd love to know what's eating my usage. Is it my plugins? The MCP servers? All I expect to find is a total.**

You can get more than a total. In Claude Code 2.1.174 (June 12, 2026), the VS Code Account & usage dialog gained usage attribution. Open the dialog with `/usage`. It shows cache misses, long context and subagents, and it breaks usage down per skill, per agent, per plugin and per MCP server. The figures cover either the last 24 hours or the last 7 days, so you can look at a single heavy day or at the pattern across a week. That release listed the addition for VS Code.